Changing the model ID in a working Claude Platform on AWS request from `claude-opus-5-6` to `claude-haiku-4-5` can turn a success into a 400 error even though both models are available there. This happens when the request still specifies an inference geography, meaning the area where the model is to run. Models earlier than Claude 4.6 don't support that setting, and Claude Haiku 4.5 is one of them. The parameter behind the error is `inference_geo`, which needs Claude 4.6 or later.